**Deployment (Claude Managed Agents)**

A deployment is the resource in Claude Managed Agents (beta, header `anthropic-beta: managed-agents-2026-04-01`) that fires sessions on a schedule. It is made with a CreateDeployment request, whose body requires two fields: `agent`, naming the agent to run, and `environment_id`, naming the environment to run it in. The fire times come from `schedule`, a cron object with an expression and a time zone.

```json
{
  "agent": "agent_abc123",
  "environment_id": "env_abc123",
  "schedule": { "type": "cron", "expression": "0 20 * * 5", "timezone": "America/New_York" }
}
```